Between last month's backup and today's restore, a bike-share operator rotated the encryption key on the server behind its fleet-rebalancing agent. The old server's log now says `sealed under a different encryption key`.

Self-hosted Claude Managed Agents resolves this when the old server receives the keys from the rotation. Set two variables in the `cma-server-keys` Secret on Kubernetes, or in the old `.env` on Docker Compose:

* `CMA_STORE__CREDENTIALS_ENCRYPTION_KEY` takes the newest encryption key.
* `CMA_STORE__CREDENTIALS_ENCRYPTION_KEYS_RETIRING` depends on the operation. For a restore, use the key that the server had when the backup was taken. For a redeploy of the old release, use the new release's value if it has one.

The bike-share operator is restoring, so the retiring variable gets last month's key and the main variable gets the newest one. With both set, start the old server again.